**One line, 2-4 noun phrases, a closing pointer**

Between two and four trigger scenarios, each written as a noun phrase such as "a pre-PR sanity check", belong in the frontmatter text of a Claude Code plugin agent. That text stays on a single line of flat prose inside its YAML scalar, and its final words direct the reader to "When to invoke" in the agent body. These three requirements govern the `description:` field, as set out in "Agent Triggering: Best Practices", a reference in the agent-development skill of Anthropic's plugin-dev plugin.